**Google Cloud, Anthropic managed. How do I GET a Managed Agents deployment run, and where does the workspace go?**

Both the project and the workspace go in the URL, and authentication is a bearer token printed by gcloud. This is the beta Get Deployment Run call on Google Cloud (Anthropic managed):

```bash
curl https://claude.googleapis.com/v1/projects/$ANTHROPIC_GOOGLE_CLOUD_PROJECT/locations/global/workspaces/$ANTHROPIC_GOOGLE_CLOUD_WORKSPACE_ID/invoke/v1/deployment_runs/$DEPLOYMENT_RUN_ID \
    -H 'anthropic-version: 2026-10-21' \
    -H 'anthropic-beta: managed-agents-2026-04-01' \
    -H "Authorization: Bearer $(gcloud auth application-default print-access-token)"
```

The host is `claude.googleapis.com`, the location segment is `global`, and the endpoint path `/v1/deployment_runs/{deployment_run_id}` follows `/invoke`. No `anthropic-workspace-id` header is used in this example. `DEPLOYMENT_RUN_ID` is the unique identifier of the run, a persistent record of one deployment execution returned as a `BetaManagedAgentsDeploymentRun` object.